Viktor is ready to switch his whole company to work-account login for its LLM gateway, and his plan is one settings file for every machine. His inventory includes unattended build servers and a batch of laptops that haven't updated Claude Code in a while.

Those two groups need different settings. The sign-in is enabled by `inferenceIdpOidc`, and it depends on a person being there to sign in.

On CI runners, self-hosted runners, and any other machine where nobody can sign in, Viktor omits `inferenceIdpOidc`. For the CI runners, he sets a credential in its place.

On machines running a Claude Code version before v2.1.347, the setting does nothing, because earlier versions ignore `inferenceIdpOidc`. Viktor leaves their current credential, such as an `apiKeyHelper` command that fetches a gateway key, in place until those laptops update.